# createUser and createUserAutoActivate Compared

The Zoom plugin in the anthropics/knowledge-work-plugins repository gives two JavaScript examples for creating a Zoom user in its "User and Meeting Creation Chain" guide. Both use axios to post to `https://api.zoom.us/v2/users`, and they differ in their action, their defaults and the state in which they leave the user.

| | `createUser` | `createUserAutoActivate` |
|---|---|---|
| Action sent | `create` | `autoCreate` |
| Default user type | 1 (Basic) | 2 (Licensed) |
| Password | Optional | Generated when none is supplied |
| Status returned | `pending` | `active` |

The password generated by the second function comes from this expression, which appends a fixed suffix to random base64 text:

```javascript
crypto.randomBytes(16).toString('base64') + '!Aa1'
```

For failures, `createUser` reads an HTTP 409 response as a sign that the user already exists and an HTTP 400 response as invalid user data.

The returned status decides how much work remains before a meeting can be scheduled. A user made by `createUser` still has to be activated, so the integration either polls `GET /users/{userId}` until the status is `"active"` or listens for the `user.activated` webhook. A user made with `autoCreate` is auto-activated, which the guide lists as the third way of handling activation.

In terms of the plugin's skills, zoom-rest-api handles the account creation and later the meeting creation. The webhooks skill is an optional addition for receiving the activation event.